Owen, a build engineer at a media company, is reviewing the guidance his colleagues follow for a recording bot that runs in Docker. He has the downloaded Zoom library in front of him and one question before approving anything: which release was this advice written for?

The guidance is the video-sdk/linux skill in the partner-built Zoom plugin, a Claude plugin for planning, building and debugging Zoom integrations, found in anthropics/knowledge-work-plugins. Under its "Document Version" heading, the skill states that it is based on Zoom Video SDK for Linux v2.x. It names the 2.x series rather than one exact release. Owen can compare his package's version with v2.x to see whether it falls in the series that the skill's instructions, such as PulseAudio setup and bundled Qt5 libraries, were based on.